At a university, an audiovisual technician wants to set up the apps on the classroom controllers from a script. He asks which call does that and whether there is a family of related calls to learn.

There is just one. In the Zoom Rooms API inventory of the partner-built Zoom plugin (`rooms.md` in anthropics/knowledge-work-plugins), the Room Apps tag contains a single operation, which configures Zoom Room Controller apps:

```
POST /rooms/controller/apps/config
```

Its operation ID is `ConfigZoomRoomControllerApps`, and its summary reads "Config Zoom Room Controller Apps". The path is relative to the base URL `https://api.zoom.us/v2`. Room Apps is the smallest of the inventory's 10 tags, and it lists no GET operation. Because scope names are defined per operation, the technician should check this operation's page on the Zoom API Hub for the exact scopes before implementing it.